# Case study: an Agent Skill for a repository of API guides

Suppose a team keeps written guides for its API in a repository and builds an Agent Skill, a `SKILL.md` with supporting files, so that Claude can draft pages and commit them. The Skill needs three parts.

**Facts about the service.** Under `## Current method`, the Skill names the v2 API endpoint, `api.example.com/v2/messages`. The previous version goes under `## Old patterns`, inside a `<details>` block headed `<summary>Legacy v1 API (deprecated 2025-08)</summary>`. That block gives `api.example.com/v1/messages` and says the endpoint is no longer supported.

**A review loop.** No script judges the prose, so `STYLE_GUIDE.md` acts as the validator. After drafting, Claude compares the page with the guide on three points: consistent terminology, standard-format examples and the presence of all required sections. Each problem is written down with a specific section reference, the draft is revised and the checklist is repeated. Finalizing and saving happen only when every requirement is met.

**Commit messages.** The team borrows three input/output pairs from a sample commit-message Skill. The input "Updated dependencies and refactored error handling" maps to this output:

```
chore: update dependencies and refactor error handling

- Upgrade lodash to 4.17.21
- Standardize error response format across endpoints
```

The other two outputs begin `feat(auth): implement JWT-based authentication` and `fix(reports): correct date formatting in timezone conversion`. A closing line states the convention in words: "Follow this style: type(scope): brief description, then detailed explanation."